With the Claude Code Analytics API, an organization on the Claude Platform can read three kinds of Claude Code activity: sessions, code changes, and tool usage. The metrics are daily and reported for each user. They include session counts, lines of code, commits, pull requests, tool acceptance, and estimated cost by model. Requests authenticate with a Console Admin API key, which an organization admin creates in the Claude Console.